# How to force an advisor call, and what to do when forcing is rejected

The advisor tool (beta on the Claude API, header `advisor-tool-2026-03-01`) lets the model handling your request, the executor, consult a more capable advisor model while it generates. Normally the executor decides when to ask. On a Messages API request you can make that decision yourself.

**Step 1: name the tool in `tool_choice`.** The value is:

```json
{"type": "tool", "name": "advisor"}
```

The field is spelled `toolChoice` in the Java and PHP SDKs and `ToolChoice` in the C# and Go SDKs.

**Step 2: check the two rejection conditions.** A `400 invalid_request_error` comes back when the executor is a model that rejects forced tool use. The same error comes back when the request turns on manual extended thinking with `thinking: {type: "enabled"}` instead of using adaptive thinking.

**Step 3: fall back to prompting if either condition blocks you.** With an Opus executor, apply Anthropic's prompting guidance for increasing advisor calls on Opus executors. With any other executor, use the mid-conversation nudge, a short reminder sent as an extra user message when the advisor hasn't been consulted yet. Neither prompt guarantees a call, so measure how often your executor actually makes one.

**Step 4: confirm that the call happened.** A `server_tool_use` block with `name: "advisor"` marks the start of a consultation. The call also leaves an entry in `usage.iterations[]` whose `type` is `"advisor_message"` and whose `model` field names the advisor. That entry is charged at the advisor model's rates, while the `"message"` entries around it are charged at the executor's rates. Counting responses that contain an `"advisor_message"` entry gives you the call rate that step 3 asks for.